gofmt and rustfmt are the formatters that the claude-automation-recommender skill, part of the claude-code-setup plugin, recommends for Go and Rust projects. The presence of `go.mod` leads to a recommended Claude Code PostToolUse hook that runs gofmt. The presence of `Cargo.toml` leads to a recommended PostToolUse hook that runs rustfmt. In both cases the stated value is standard formatting for the language.